Opus and Sonnet share one system card at version 5.6, but at version 5 they are documented apart. Detailed documentation of Claude Sonnet 5 lives at https://www.anthropic.com/claude-sonnet-5-system-card, and that of Claude Opus 5 lives at https://www.anthropic.com/claude-opus-5-system-card. Only the model family name differs between the two addresses. The first opens the Claude Sonnet 5 System Card and the second opens the Claude Opus 5 System Card.